**`search_mcp_registry`**

`search_mcp_registry` is a tool described in the cowork-plugin-customizer skill, part of the cowork-plugin-management plugin in Anthropic's anthropics/knowledge-work-plugins repository. It searches the MCP directory for available connectors. The input is an object with a single `keywords` field holding an array of search terms, and the output contains up to 10 results.

```json
{ "keywords": ["array", "of", "search", "terms"] }
```